**Pull request comments: adding token handling to a ticketing MCP server**

*Context.* This MCP server will be called by agents from a self-hosted Claude Managed Agents deployment. The agents' access tokens come from an OAuth authorization server, in exchange for workload authorization grants, which are JWTs that the deployment signs. The reviewer left five comments.

**1. Token check.** "The middleware looks at expiry and scope only. Before we act on a request, we verify or introspect the token and check four things: issuer, expiry, scope, and audience. Add the two that are missing."

**2. Status codes.** "Every rejection returns `403` here. Reserve `403` for a missing scope. A request with no token, or with an invalid one, gets `401`."

**3. Late failures.** "The catch block around the ticket-creation tool turns exceptions into `401`. By that point the tool has already started, so any failure has to go back as a tool error. Otherwise the deployment can resend the request and the tool runs twice, which for us could mean a duplicate ticket."

**4. Debug output.** "The tool result echoes the incoming token. Remove it. Tokens belong neither in tool results nor in tool descriptions."

**5. Metadata route.** "The well-known address redirects to another path. Our RFC 9728 metadata must be served there directly, with no redirect. Our `401` also gives a `resource_metadata` address, so the metadata must be served at that address as well, again without redirecting. Please pass the same point to the authorization server's administrator: their RFC 8414 or OpenID Connect metadata can't redirect either."